A pull request that plainly violates a project-wide rule can be flagged by Claude Code's Code Review, with the severity level chosen to match the particular issue. To have such a rule considered in reviews, write it in the repository's `CLAUDE.md` or in an `AGENTS.md` file, since those are the files intended for rules that cover the whole project.